**I noticed tools starting with `discovery_` in the Rampify plugin for Claude. What are they, and how many exist?**

They are the tools for Rampify's Discovery research, in which Claude answers questions a buyer would ask and Rampify records whether your business comes up and which sites get cited. Rampify's listing names six. Four are submit tools: `discovery_submit_prompts`, `discovery_submit_subagent_results`, `discovery_submit_clarify_answers` and `discovery_submit_profile_enrichment`. The other two are record tools: `discovery_record_filed_spec` and `discovery_record_keywords_derived`. They appear in the same tool list as Rampify's other tools, such as `crawl_site` and `create_content_spec`.